A dental-supply wholesaler's ordering bot chats with clinic staff, searches the catalogue and returns JSON to an order tool. It runs on Claude Haiku 4.5, and its developer is preparing the move to Claude Haiku 5.5 without a clear idea of which parts of the prompt to retest.

Anthropic's guide "Prompting Claude Haiku 5.5" describes the differences from Claude Haiku 4.5 in eight areas:

- system prompt adherence in chatbots
- early stopping in long agent prompts
- mid-turn user messages
- verification on coding tasks
- JSON output with your own tools
- search
- effort levels
- safeguard refusals

For this bot, system prompt adherence, search and JSON output with its own tools match the product most closely. The developer reads the Claude Haiku 5.5 guide first and then turns to Anthropic's general prompting techniques.